**We've added Tasks support to our MCP server. Where do we announce it so clients can see it?**

Put it in the result that your server returns for `server/discover`, the method that every server MUST implement in Model Context Protocol (MCP) revision `2026-07-28`. The Tasks extension is identified as `io.modelcontextprotocol/tasks`, and that identifier goes in the `extensions` map within `capabilities`:

```json
{
  "capabilities": {
    "tools": {},
    "extensions": {
      "io.modelcontextprotocol/tasks": {}
    }
  }
}
```

In this example, `extensions` sits beside the `tools` capability. The empty object after the identifier tells clients that the server supports Tasks with no additional settings.